**Reporting a cancelled or broken browser download (Claude Messages API)**

Cancelled downloads and failed downloads share one report in the Claude Messages API. When either happens during a browser toolset call, the caller adds an entry to the `state_changes` array of the `browser_state` block it returns in the `tool_result`. That entry identifies the download through `download_id` and `url`. If the reason is known it can be written in `error`, a field that is optional and can be left out. The type covering both outcomes is `download_failed`.

```json
"state_changes": [
  {"type": "download_failed", "download_id": "d4", "url": "https://example.com/video.mp4"}
]
```